From a shell, refreshing a cached Claude prompt takes a saved copy of the last request body and one pipeline. The body needs zero output tokens and no streaming flag, since a request with `max_tokens: 0` cannot stream. It also has to travel with the same headers as before, any `anthropic-beta` header included. Piping a `jq` edit into cURL produces the prompt cache keep-alive request:

```bash
# last_request.json holds the body of the previous request
jq '.max_tokens = 0 | del(.stream)' last_request.json | \
  curl https://api.anthropic.com/v1/messages \
    -H "x-api-key: $ANTHROPIC_API_KEY" \
    -H "anthropic-version: 2026-10-21" \
    -H "content-type: application/json" \
    --data-binary @-
```